Chidi, a platform engineer, has two recurring jobs on his workstation: one only reads code, while the other edits files. He wants them to have different levels of freedom, and this morning one of them seems frozen partway through.

In Claude Code Desktop, each scheduled task has its own permission mode, which governs when Claude prompts for approval. Chidi sets it when creating or editing the task, so the two jobs can differ. Allow rules from `~/.claude/settings.json` also apply to scheduled task sessions, so what he has already allowed there carries over.

If the frozen run is stalled on a permission prompt, he answers it in that run's session. He gets there from the task's detail page by clicking the run's row in the **History** list. Local scheduled tasks require Claude Desktop 1.1.5368 or later.